Every entry in the `specs` field of an extracted request for quotation must come with a source reference; one that lacks a reference is not allowed. Tolerances get an explicit prohibition as well, in that Claude may not infer one from a drawing, and may not infer one from a photograph of a drawing either. Both restrictions are written into customer-inquiry-intake, a skill of the Claude for Manufacturing plugin.